Dana runs a bicycle repair shop and has spent three evenings dragging text boxes around a word processor, trying to make a business card that looks like the shop's sign. The fonts never match and the colors drift.

Claude fits this job. It can read images, process design references and write code, and that combination lets it generate visual brand materials such as business cards, flyers and other marketing pieces. Dana uploads the shop's branding guidelines, the document that records its fonts, colors and spacing, and tells Claude which materials she needs: a card for the counter and a flyer for the window. Claude generates files that match those guidelines. The results are ready to send to a printer, or Dana can edit them herself.